# Lab notes: three citable inputs in one message with the Claude API C# SDK

**Setup.** A support bot answers from two short internal texts and one retrieved snippet. Every one of them should be citable, meaning Claude's answer can point back to it.

**Observation 1: the setting is repeated.** Citations are enabled document by document. Both `DocumentBlockParam` entries therefore carry `Citations = new CitationsConfigParam { Enabled = true }`, and the search result sets the same thing in the target-typed form `new() { Enabled = true }`.

```csharp
Content = new List<ContentBlockParam>
{
    new DocumentBlockParam
    {
        Source = new PlainTextSource("Support opens at nine."),
        Title = "Hours",
        Citations = new CitationsConfigParam { Enabled = true },
    },
    new DocumentBlockParam
    {
        Source = new PlainTextSource("Tickets are answered in order."),
        Title = "Queue",
        Citations = new CitationsConfigParam { Enabled = true },
    },
    new SearchResultBlockParam
    {
        Source = "https://docs.example.com/api",
        Title = "API Reference",
        Content = [new() { Text = "Rate limit: 1000 requests per hour." }],
        Citations = new() { Enabled = true },
    },
    new TextBlockParam { Text = "When does support open, and what is the rate limit?" },
},
```

**Observation 2: text enters differently.** A document's words are passed as the constructor argument of `PlainTextSource`. A `SearchResultBlockParam` takes a list of text items in `Content`, next to its `Source` and `Title`.

**Observation 3: one container.** Documents, search results and the question all belong to the `UserMessageParam`'s `List<ContentBlockParam>`, where an `ImageBlockParam` would go as well.

**Observation 4: accessor names diverge.** When reading the citations back, the accessor for the plain text documents is `TryPickCitationCharLocation`, singular like `TryPickCitationPageLocation` and `TryPickCitationContentBlockLocation`. The snippet's accessor is `TryPickCitationsSearchResultLocation`, plural like `TryPickCitationsWebSearchResultLocation`.